**Pointing a fresh token at the right mount**

Replacing the GitHub credential of a repository that is already mounted works on an existing Claude Managed Agents (beta) session, provided the update can name its target. Look in the session creation response, or call `GET /v1/sessions/{session_id}/resources` later, to find that name. What you need is the repository resource's `id` field, which the Go and C# SDKs expose as `ID`.